**Q: I'm following the Zoom plugin's Windows video rendering example. Which object creates the class that manages the video windows, and who frees it?**

The delegate does both. In the Windows video rendering example of the Zoom plugin's Video SDK skill (`partner-built/zoom-plugin` in anthropics/knowledge-work-plugins), `MyDelegate` derives from `IZoomVideoSDKDelegate`, the interface whose callbacks it overrides, and it owns a `VideoCanvasManager`, the helper class that handles video subscriptions and their windows. The constructor builds the manager from the parent window's `HWND` and the `IZoomVideoSDK*`, and the destructor deletes it.

```cpp
class MyDelegate : public IZoomVideoSDKDelegate {
private:
    VideoCanvasManager* m_videoManager;

public:
    MyDelegate(HWND parentWindow, IZoomVideoSDK* sdk) {
        m_videoManager = new VideoCanvasManager(parentWindow, sdk);
    }

    ~MyDelegate() {
        delete m_videoManager;
    }
    // ... other callbacks
};
```